**Q: The user already approved the parent skill from our MCP server. That covers the skills in its subfolders too, doesn't it? I'd rather not prompt twice.**

It doesn't cover them. In SEP-2640, the Model Context Protocol (MCP) Skills Extension proposal (created 2026-04-23, Final), approval is per skill and says nothing about skills nested within the approved one.

Activating a nested skill requires fresh, explicit user consent, and the enclosing skill's approval is no substitute. Activation means loading it as a skill in its own right, whether through the host's skill-loading machinery or by giving effect to its `SKILL.md` frontmatter.

After activation, it is an ordinary skill. Its frontmatter takes effect under the same rules as any other MCP-served skill, including the approval gate on the `allowed-tools` field.